When cost must stay low on a Claude Managed Agents team (beta) of type `multiagent_20261001`, or workflow runs are simply not wanted, an explicit opt-out is required, because the feature is active by default. In the opposite case, where runs over many items are useful, the agent gets `{"type": "enabled"}`, a `system` prompt line on when a run should start, and a budget on its session. Both values belong to the `workflows` member that controls dynamic workflows, and the opt-out reads `workflows: {"type": "disabled"}`.